**Q: What options does Claude Enterprise give us for capping spend? Can I just set one number for the company and be done?**

Claude Enterprise plans have three levels of spend limits, and you should implement all of them. The organization level covers the entire org, group controls cover groups with role-based access controls (RBAC), and the individual level covers a specific user. The Primary Owner or an Owner sets each one. Limits cascade, meaning a user can never exceed the org-level limit. Be careful with that company-wide number, because all accounts lose access to Claude Enterprise once the organization limit is hit.